Priya runs IT for a logistics firm whose staff use Claude Desktop through the company's LLM gateway. A dispatcher who lets Claude work without approving every step asks her who stops it from doing something risky, and she wants an accurate answer.

The feature involved is Auto mode in Claude Desktop. While a session is in Auto mode, a safety check looks at Claude's actions and blocks any that it judges risky. Because Priya's deployment goes through an LLM gateway, the reviewer is by default the model provider behind that gateway. Its decision on each action is called a verdict. Claude Code also has a built-in safety check that can take over, but that check is temporary. Priya can tell the dispatcher that, in the default setup, the provider judges the actions and the ones it finds risky are blocked.